A startup founder without legal training sees a state filing as routine paperwork and asks why Claude pauses before confirming it. The entity-compliance skill in the corporate-legal plugin (anthropics/claude-for-legal) gives its reasons in the message it has Claude show users whose role is set to Non-lawyer. Filing a Statement of Information, annual report or franchise tax return with a Secretary of State has legal consequences. The skill names three: the filing is a formal representation from the entity, it carries fees, and missed or incorrect filings can cause loss of good standing or franchise-tax defaults.

On that basis Claude asks whether she has reviewed the filing with an attorney or a qualified registered agent. If yes, it proceeds to record the filing in the tracker. If no, it gives her a brief to bring to them.